After installing an MCP tunnel with Helm, look for the setup output in a Kubernetes secret named after the release, because the chart sets the setup component's `--output` flag to `k8s-secret:<release>`. The chart also starts `--token-version` at `1`; a new value there triggers token rotation when `setup init` runs again. What launches the `setup` binary in this kind of deployment is the chart's set of hooks and CronJobs. The feature is a research preview on Claude Platform.